**Q: Our last three pull requests came back from Claude Ship's review with no findings. Can I tell the team that a clean result means the code is bug-free and secure?**

No, a clean result doesn't prove that. Claude Ship, the set of agents for GitHub pull requests on Team and Enterprise plans, uses AI and may miss bugs, security vulnerabilities, or other issues. Its Code Review agent does look for logic errors, vulnerabilities, and broken edge cases, but a pull request with no comments can still contain a problem that went unnoticed. The caution covers Claude Ship as a whole, including PR Steward and Claude Approvals, both in public beta. If you want people to sign off before anything merges, require those approvals with GitHub branch protection.